A product plan for an Apple-platform app might call for processing Claude requests in batches, using the Files API, or counting tokens. All three needs meet the same obstacle if the app talks to Claude through Apple's Foundation Models framework: Apple's provider protocol has no way to represent them. Because of that, the beta Swift package Claude for Foundation Models does not offer them. Direct access to the Messages API in another language is what the Client SDKs provide.